Tomás, a freelance web developer, installed an add-on for Claude Code and the installation finished, yet the add-on does nothing. He is about to remove it and try again.

One explanation is that the plugin's author chose to have it start turned off. Claude Code plugins have a `defaultEnabled` field that lets an author do this. A plugin set up that way is installed but stays off until the user turns it on, so what Tomás needs is to enable it.

There are two ways. In his shell, he can run the enable command with the plugin's name in place of `<name>`:

```bash
claude plugin enable <name>
```

Inside a Claude Code session, he can instead run `/plugin`, open the **Installed** tab, and turn the plugin on from there.